**`inferenceGeo`, `InferenceGeo` and `inference_geo`**

These are three spellings of one agent field in self-hosted Claude Managed Agents: `inferenceGeo` in Java and PHP, `InferenceGeo` in C# and Go, and `inference_geo` otherwise. It pins the region where inference runs, and only a server on the `anthropic` provider supports it. On every other provider, a request that sets the field is refused. Agents that already have a pinned region keep running and displaying it after a move off `anthropic`, but the server ignores the pin without warning, so verify beforehand that the new provider runs in that region.